**Q: Our agent stack pulls in loads of open-source packages and I honestly can't tell which are looked after. Is there an automated way to check?**

Anthropic's "Zero Trust for AI Agents" guide points to OpenSSF Scorecard for this. The tool automatically scores each dependency on signals like branch protection, fuzzing coverage, signed releases and maintainer activity. It runs in CI (continuous integration) and helps identify unmaintained packages.

The guide's reasoning is that, beyond deliberate attacks, most software supply chains are mostly open source, and most open-source projects have no service-level agreement. It therefore advises evaluating the security health of every dependency that agent infrastructure loads.